If your automation rebuilds missing resources under their former names, check it against a rule of customer-owned storage in the Enterprise Frontier Safeguards (EFS) beta. Once an Amazon S3 bucket that a workspace used has been deleted, it shouldn't be re-created with that name for as long as its storage destination is still listed. The correct path is setting up a new bucket with a new name.